**Download Eligibility List on Claude Platform on AWS**

Download Eligibility List on Claude Platform on AWS is a SigV4-signed GET request that returns one eligibility list version's file. The host includes the AWS region, curl signs with `--aws-sigv4`, and this example also sends a session token and the workspace ID. The endpoint is in beta and restricted to platforms that Anthropic has approved for this.

```bash
curl https://aws-external-anthropic.$AWS_REGION.api.aws/v1/user_profiles/eligibility_lists/$ELIGIBILITY_LIST_ID/content \
    -H 'anthropic-version: 2026-10-21' \
    -H 'anthropic-beta: platform-efs-attestation-2026-11-05' \
    --aws-sigv4 "aws:amz:$AWS_REGION:aws-external-anthropic" \
    --user "$AWS_ACCESS_KEY_ID:$AWS_SECRET_ACCESS_KEY" \
    -H "x-amz-security-token: $AWS_SESSION_TOKEN" \
    -H "anthropic-workspace-id: $ANTHROPIC_AWS_WORKSPACE_ID"
```